Human review and approval are required before any patch from an Anthropic Claude Mythos 5 vulnerability scan can be implemented. To apply a fix, users can open Claude Code on the web, where the interactive patching runs on whichever models their organization has access to in Claude Code. Having run a scan on Mythos 5 does not make Mythos available there or on other surfaces. Anthropic stated these conditions in August 2026 for its scanning product, Claude Security.